A payment reminder to one known address can be sent from a chat button in Anthropic's email-agent demo. The action's handler interpolates parameters such as `invoiceNumber`, `amount` and `daysPastDue` into a template string to build `body`, passes `to`, `subject` and `body` to `context.sendEmail`, and hands back the result. In the claude-agent-sdk-demos repository, the action-creator skill names this pattern "Send Email to Specific Recipient".

```typescript
await context.sendEmail({
  to: "accounts.payable@acmecorp.com",
  subject: `Payment Reminder: Invoice ${invoiceNumber}`,
  body
});
```